**Capabilities and Tool Names Compared in the Datarails FinanceOS Connector**

The Claude marketplace listing for Datarails FinanceOS, a connector to a company's consolidated financial data, describes the product in two ways: as a set of things users can do and as a set of tool names. The table places them side by side. The listing gives the tools by name only, so the matches rest on shared wording.

| Capability the listing states | Tools with related names |
|---|---|
| Discover the organization's defined business metrics and check their health | `list_business_metrics` |
| Aggregate and filter raw finance tables | `start_aggregation_by_alias`, `start_aggregation_by_id` |
| Profile data quality | `profile_categorical_fields`, `profile_numeric_fields` |
| Look up FX (foreign exchange) rates | `get_currency_rates` |
| Look up DR.GET Excel functions | `list_xl_functions` |
| Browse the company profile | `list_company_profile_sections`, `get_company_profile_sections` |
| Browse the filebox | `list_filebox` |
| Browse the org structure | `get_org_users` |

Several tools for finding and reading data do not echo any single phrase in the description. They are `list_data_models`, `list_aliased_fields`, `get_fields_by_id`, `get_data_by_alias` and `get_data_by_id`. Two more, `get_connector_status` and `get_workflow_guide`, also have no matching phrase among the stated capabilities.

Read by its verbs, the capability column splits into two halves. The first three rows concern work on metrics and tables: discovering, checking, aggregating, filtering and profiling. The last five rows concern looking things up and browsing, and they cover rates, Excel functions and information about the company itself.